Conditional accuracy, meaning the rate of being correct on the occasions when a solver claims "solved," is the metric that Anthropic's math-olympiad skill says matters. Guessing works against it, and the skill ranks a confident wrong answer below an honest failure. So after 3 failed revise cycles it halts with the verdict "no confident solution" and reports the approaches tried, the lemmas or partial results that survived verification, and the hole that remains unfixed. This stage is step 7, calibrated abstention.